**Q: I heard Claude Code got a way for multiple agents to collaborate. When it launched, it was switched on for everyone, right?**

No, it launched as an opt-in feature. Claude Code 2.1.32 added agent teams, a feature for multi-agent collaboration, as a research preview. Using it required setting an environment variable:

```
CLAUDE_CODE_EXPERIMENTAL_AGENT_TEAMS=1
```

The changelog attached a warning as well: agent teams is a token-intensive feature. Anyone trying it on version 2.1.32 therefore had two things to know in advance, namely that the variable had to be set to `1` and that multi-agent collaboration through agent teams would consume a lot of tokens.